**Lessons after Steerability**

*I've worked through all four core topics in the Claude Academy course "AI Capabilities and Limitations" and just finished "Try It Out: Steerability". Which lessons do I still have left?*

Two remain, both in the closing section titled "Putting it all together and next steps". The first is "When Properties Collide" and the second is "Next Steps". This section follows the four core topics (Next Token Prediction, Knowledge, Working Memory and Steerability), so Steerability is the last topic section before it. Once you are past "Next Steps", the lessons are done and the course moves on to its Course Quiz and then the completion badge.